**Is the plugins beta header mandatory when uploading a version?**

*My teammate insists that requests fail without `anthropic-beta: ce-plugins-2026-09-01`, so we've pasted it into every script.*

It's optional. Create Plugin Version in the Claude Plugins API (`POST /v1/organizations/plugins/{plugin_id}/versions`, for Claude Enterprise organizations) accepts the `anthropic-beta: ce-plugins-2026-09-01` header but doesn't require it, so your scripts may keep it or drop it. One condition comes with dropping it: a request that omits this beta header must send the `anthropic-version` header. For example:

```bash
curl https://api.anthropic.com/v1/organizations/plugins/$PLUGIN_ID/versions \
    -H 'Content-Type: multipart/form-data' \
    -H 'anthropic-version: 2026-10-21' \
    -H "Authorization: Bearer $ANTHROPIC_API_KEY" \
    -F 'files[]=@/path/to/file'
```